A technical writer uses Claude Code for quick edits to documentation and connects through the Claude API. Her model thinks by default, and she wants that thinking switched off for these small jobs. A teammate who connects through a third-party provider asks whether the same change reaches him.

Claude Code 2.1.166 made three controls disable thinking on models that think by default via the Claude API: `MAX_THINKING_TOKENS=0`, `--thinking disabled`, and the per-model thinking toggle. Any of them serves her purpose. She can start Claude Code in either of these ways:

```bash
claude --thinking disabled
```

```bash
MAX_THINKING_TOKENS=0 claude
```

The answer for her teammate is no. The change applied to the Claude API, and behaviour on third-party (3P) providers was unchanged in that release.